# Worked example: messaging Claude Code sessions beyond your laptop

Priya runs Claude Code v2.1.248 on a Mac laptop. She wants Claude to use cross-session messaging, which sends text between her sessions through the `SendMessage` tool, to ask a session on her office workstation whether a migration finished.

**First attempt.** Her laptop session authenticates with an API key, and Claude can't find the workstation session. Cloud sessions and sessions on other machines are found only from a session connected to Remote Control. That requires a claude.ai sign-in as the active authentication, plus the other Remote Control requirements. Amazon Bedrock, Claude Platform on AWS, Google Cloud's Agent Platform and Microsoft Foundry would fail in the same way as the API key.

**Second attempt.** She signs in with claude.ai and connects the laptop session to Remote Control. Her recent cloud sessions now appear in `/list-agents`, since a cloud session is listed while the current session is connected. The workstation session appears because it also runs with Remote Control. For another machine, both ends are needed.

**Reading the list.** The workstation session is marked `offline`. Claude's message goes through, and it arrives only once the workstation reconnects. One cloud session is marked `can't receive cross-session messages`. A message to it never leaves the laptop, and the `SendMessage` result begins `Not sent`.

**A gap in the list.** An older cloud session, started before many others, isn't shown. Claude Code reads the cloud and other-machine lists from newest to oldest and stops after a bounded number of pages. This session fell past those pages, so Claude can't message it by name.